**Q: Our Claude-powered product has six different flows. I was picturing one big eval suite that produces a single score for the whole thing. Good idea?**

Split it up. The scoping rule is one flow, one eval, so six flows means six evals. Each eval has its own input examples, runs that flow of the application against them, and grades the outputs in a way suited to that flow. Building one grand unified eval is a known way for this work to go wrong. You also don't need all six at once: build the eval for the flow you currently need to measure, for example the one whose prompt you're about to rewrite, and stop there.